**Q: What can Claude Tag look at when doing a task? Do I have to paste everything in?**

You don't need to paste everything. Claude Tag can read the channel, search the workspace, and use the connections or attached files of the channel you are working in. Your job in the request is to point to the inputs you want it to use, such as a particular thread or an attached file.

If you already have an example of a good result, like last quarter's version of the same report, include it as well. You can link it, paste it into the message, or simply tell Claude where to find it.